**I've been burned before by reports that quietly used the wrong time frame. How is Claude supposed to handle dates when it runs a portfolio report through the Claude for Financial Advisors plugin?**

Anthropic's plugin gives Claude three instructions in `partials/rules/report-only-systems.md`, the file covering portfolio systems that run reports but supply no structured holdings. Before the run, Claude sets the report's start and end to the period that the work covers. It never passes through a date range that came pre-filled in the report's parameters. And wherever the report appears, Claude states the period it covers. The stated purpose is that "a wrong range is visible rather than silent," since a run with the wrong dates still succeeds.